**Putting the new settings folder in place**

Dmitri has prepared `/etc/claude-desktop-ssh.new` on a game studio's Linux host, where Claude Desktop SSH remote sessions fail with `Couldn't start Claude Code on <host>`. He wants to bring the new folder into use without deleting the old one yet. Having read the warning about lost turns, he runs three lines as root in a terminal on the host:

```bash
test -d /etc/claude-desktop-ssh.new &&
mv -fT /etc/claude-desktop-ssh /etc/claude-desktop-ssh.old &&
mv -fT /etc/claude-desktop-ssh.new /etc/claude-desktop-ssh && echo swapped
```

The first line confirms that the new folder exists, the second keeps the old one as `/etc/claude-desktop-ssh.old`, and the third moves the new one into place and prints `swapped`. One step remains afterward: Dmitri restarts any container or sandbox into which the folder is mounted.